Adaptive thinking, written `{ type: 'adaptive' }`, is what a TypeScript Agent SDK session gets by default, provided the model is one that supports it. To control Claude's reasoning behavior yourself, pass a `ThinkingConfig` value in the options of `query()`. The name of that option is `thinking`, and the default stated here applies only to supported models.

```typescript
const options = {
  thinking: { type: "adaptive" }, // same as the default on supported models
};
```